**Reserved names in an upstream's `headers:`**

The `headers:` map on a Claude apps gateway upstream (Claude Code v2.1.277 or later on every replica) can't use names that the gateway reserves. Reserved names include:

* `authorization` and `x-api-key`
* `host`, `content-type`, and `user-agent`
* any name that begins with `anthropic-`, `x-goog-`, `x-amz-`, or `x-amzn-`

With one of these in `gateway.yaml`, the gateway refuses to start, and its startup error names the header at fault.